A developer porting a sailing-club assistant to Java is hunting for the place to type the name `get_weather`, the argument schema and the parsing code, all of which she wrote by hand in the old version.

With the Claude Java SDK's tool runner (beta), which runs tools when Claude calls them, the SDK works these out from the input class given to a `BetaRunnableTool`. It generates the JSON schema from the class, parses incoming arguments into it, and names the tool by converting the class name to snake case.

```java
@JsonClassDescription("Get the current weather in a given location")
static class GetWeather {
    @JsonPropertyDescription("The city and state, e.g. San Francisco, CA")
    public String location;
}
```

`GetWeather` therefore becomes `get_weather`, so choosing the class name is choosing the tool name. The SDK additionally sets `strict: true` on the tool, which enables strict tool use without her adding the flag.